**Q: Lost my phone, and Claude wants a texted code. Support can just verify me and switch it off, can't they?**

They can't. With two-step verification on, there's no way past the "Confirm it's you" screen without a code, and Claude's Support team can neither turn the feature off for you nor sign you in without one.

Two things help. If you lost your phone or SIM card but the number is still yours, your mobile carrier can usually move it to a new SIM card so codes reach you again. And if any browser or app is still signed in to Claude, don't log out of it; it should keep working for now.